**Can I verify answers from my own backend with a second model call?**

*Fine, no checker subagents for my support bot on Claude Managed Agents. But what if my server sends each answer to another session for review?*

That is the same extra pass in a different place. For a Claude Managed Agents (beta) agent that answers one question at a time, avoid a client-side second pass just as you would avoid a roster of checker subagents. This covers a re-check loop, another session, or another model call that checks the answer, votes on it or requests a further answer. Each of these multiplies the cost of every answer your bot gives.

Validation in your own code that calls no model is acceptable, for example confirming that cited quotes appear verbatim in the original document.